**Q: I was reading my logs and saw a Zoom RTMS address like `wss://rtms-sjc1.zoom.us/...`. Does the `sjc` bit mean something? Are there others I might see?**

It's a region code. Zoom RTMS server URLs contain a code for the server's location, and `sjc` stands for San Jose, California. The RTMS connection architecture guide in the Zoom plugin for Claude (`anthropics/knowledge-work-plugins`) lists five codes:

| Code | Location |
|---|---|
| `sjc` | San Jose, California |
| `iad` | Washington DC |
| `sin` | Singapore |
| `fra` | Frankfurt, Germany |
| `syd` | Sydney, Australia |

A URL carrying `fra` therefore points to Frankfurt, and one carrying `sin` points to Singapore. For production, the guide advises routing to workers in the same region as the Zoom server for lower latency.